`inferenceBedrockProfile` ("AWS profile name") can be left unset in Claude Desktop on 3P. In that case, Code sessions over SSH use the AWS profile called `default`. One folder is excluded: `default` is never taken from `~/.aws`, so sessions need a launcher with that folder. The folder of AWS files is controlled by `inferenceBedrockAwsDir`, which itself defaults to `~/.aws` when no bearer token is set.